**New to long-running agents here. Claude produces test results, loose observations, and code changes. Where does each one go so the next session can use it?**

Sort them by kind. Test results and task status are structured information, so store them as JSON or another structured format; a file like `tests.json` makes the schema requirements explicit to Claude. General progress and context, such as what got fixed and what to look at next, fit freeform text, for instance a `progress.txt` file. The code changes belong in git, which keeps a log of what has been done and provides checkpoints that can be restored. You end up with three stores: a structured file for data, plain notes for narrative, and git for history and rollback.